**Go-live checklist for an Enterprise Frontier Safeguards workspace on Claude Platform on AWS**

Enterprise Frontier Safeguards (EFS) is in beta. After you save the EFS settings for a workspace in the Claude Console, hold production requests until each gate below is cleared.

**Gate 1: Sealed Safety Data reaches your bucket.** Sealed Safety Data consists of prompts, responses and model reasoning, encrypted in Anthropic's format.

- [ ] Only test requests, free of sensitive data, have gone to the workspace.
- [ ] A new object has appeared under `slab/` or `safeguards-data/slab/` in the bucket picked for **Sealed Safety Data storage**. Such objects start arriving once the bucket selection takes effect.
- [ ] Ten minutes have passed since that first new object.

**Gate 2: The evidence belongs to this workspace.**

- [ ] No other workspace was already writing to the same bucket. If one was, fresh objects say nothing about whether your change is live, and you need to ask your Anthropic account team before real traffic starts.

**Gate 3: Safety Cases and Transcripts go to the right place.** These are the records that your own team reads. Open the Workspaces page, select the workspace, and look at **Cases, transcripts** under **Data retention**.

| What the field shows | Action |
| --- | --- |
| The bucket picked for **Safety Case and Transcript storage** | The gate is cleared. |
| A different bucket, or the field is missing | Contact your Anthropic account team, and keep real traffic away until then. |
| **Not copied to your storage** | Go to the workspace's Data retention page, choose your bucket under **Safety Case and Transcript storage**, and click **Save**. |